**Idempotency, dedupe and token isolation in the Zoom plugin's meeting architecture**

Idempotency and dedupe is the second core consideration of the Zoom plugin's distributed meeting architecture in anthropics/knowledge-work-plugins, and token isolation is the third. Under the second, every create request must carry an idempotency key supplied by the caller, and webhook events are deduplicated by a stable event key. Under the third, access tokens come from a central token broker protected by a distributed lock, implemented with Redis or a Postgres advisory lock.